**Q: We're onboarding a whole team of agents into Zoom Contact Center and would love to create their profiles in one go. Which classic permission has the bulk operations?**

The batch APIs are associated with `contact_center_user:write:admin`, the classic Zoom OAuth scope described as "View and manage all contact center user's details". For profiles, it covers Create a user's profile, Update a user's profile and Delete a user's profile, plus Batch create user profiles, Batch update user profiles and Batch delete user profiles.

Status changes follow the same pattern, with Update a user's status and Batch update user status. The scope's remaining APIs are Assign inbox access users, Unassign inbox access users and Command control of a user. This list appears in `classic-scopes.md` in the Zoom plugin for Claude.